**I copied the Kubernetes recipe for self-hosted runners, added `CLAUDE_RUNNER_USE_GIT_PROXY=1`, and now the pod dies on every restart. What did I break?**

Check the capacity setting first. The Kubernetes and Docker Compose recipes for deploying Claude Code self-hosted environments (public beta, Team and Enterprise plans) use `--capacity 4`. The Anthropic git proxy, which has Anthropic serve git for sessions, requires one session per runner process.

If you add `--use-anthropic-git-proxy` or `CLAUDE_RUNNER_USE_GIT_PROXY=1` to either recipe without changing the capacity to `1`, the runner exits at startup every time your orchestrator restarts it. Set `--capacity 1`, and run more replicas to get your parallelism back.